# Claude Commerce Agents: an overview

Claude Commerce Agents is the GitHub repository `anthropics/commerce-agents`. It supplies two agents built on Claude, one for each side of a store. The shopping agent is meant to be embedded in a business's app, where customers talk to it. The merchant agent serves the business's own staff, who use it to run the back office.

The repository's organizing idea is a single definition per agent. An agent's prompt, skills, tool contracts and gates are written once, and that definition then runs in three settings: on the Messages API, on the Claude Agent SDK and on Managed Agents. Four runnable verticals demonstrate both agents over the same libraries. Readers who want the reasoning behind the design can turn to the blog post "The anatomy of effective commerce agents" at claude.com/blog/the-anatomy-of-effective-commerce-agents, which explains the design decisions behind the repository.

Two notes set expectations for anyone exploring the code. The first concerns the sample content: all companies, brands, products and people that appear in the repository are fictional, and ACME is the only company in it. The second concerns side effects. Nothing in the repository places an order, charges a card or changes a live listing. On the shopping side, `checkout` renders the cart and leaves it to the host (the application around the agent) to complete. On the merchant side, each write stays staged until a person approves it. Business rules, authorization and compliance belong to the deployment that adopts the agents.